**Which tools does a Bash permission rule cover in Claude Code?**

*`Bash(npm run *)` in my rules. Bash tool only? What about PowerShell?*

A `Bash(...)` rule covers two tools: Bash and Monitor. Claude Code matches the command pattern in the parentheses, here `npm run *`, for calls from either one.

The PowerShell tool has a rule format of its own, also based on command pattern matching. To write a rule for PowerShell commands, use the `PowerShell` name:

```
Bash(npm run *)
PowerShell(Get-ChildItem *)
```

The first line applies to Bash and Monitor, and the second applies to PowerShell. Both follow the general `ToolName(specifier)` format, which Claude Code accepts in `permissions.allow` and `permissions.deny`, in `/permissions`, and in the `--allowedTools` and `--disallowedTools` flags.